**I'm finishing the Parameter Strategy phase in the Bio-Research plugin's problem-selection workflow. I assumed the goal was to lock down as many choices as possible so the plan is solid. Is that right?**

No. The checkpoint for Parameter Strategy (Skill 4) in the scientific-problem-selection skill asks whether you have fixed 1-2 meaningful parameters while maintaining flexibility, and it tells you to adjust if the plan is too rigid. You should leave the phase with four deliverables: a complete parameter inventory, a strategic rationale for your fixed/floating decisions, a flexibility matrix for contingencies, and a project ensemble. The project ensemble is a family of related projects.